The Clinical Trial Forecast README gives three pieces of advice for the start of a run in Claude Science. When the app asks for the run folder, the user should choose Read & write. The user should stay nearby for the first few minutes. Any other folder or website request that was not expected should be refused, since a files-only run, one limited to the user's supplied files, needs neither.